A fabricated pinpoint, meaning an invented reference to a specific article or paragraph, gets past a reader most easily when it carries no label; a bare "Art. 22(1)" is the example given. To prevent this, Claude is told to attach a tag to any regulation, statute, rule, directive, standard or guidance on which its classification rests, whether the cite sits in the reasoning, the explanation of a red line or the list of conditions. The requirement comes from use-case-triage, a skill in the ai-governance-legal plugin of Anthropic's claude-for-legal repository, which notes that triage typically stays high-level.